**Old habit from years of wrapping REST APIs: I write an interface for every payload. Same approach for Claude in TypeScript?**

Skip that step here. The Claude TypeScript SDK (`@anthropic-ai/sdk`) already ships types for the API's data structures, and they are meant to be used for all of them. You reach them through the default `Anthropic` import. `Anthropic.MessageParam` types an entry of the `messages` array that you send, and `Anthropic.Message` and `Anthropic.Tool` are available in the same way, among others. Redefining equivalent interfaces by hand is the thing to avoid.

```typescript
import Anthropic from "@anthropic-ai/sdk";

const history: Anthropic.MessageParam[] = [
  { role: "user", content: "Summarize this changelog." },
];
```

If you already have homemade message or tool interfaces in the project, replace them with the SDK's versions.